**Q: Rebound some `diff:` actions under `DiffDialog` in Claude Code. Ran `/diff`. No effect. Why?**

You may be looking at a different viewer from the one those actions control. The diff actions in the `DiffDialog` context, such as `diff:dismiss` and `diff:nextFile`, reach only Claude Code's earlier diff viewer. `/diff` opens that viewer under two conditions: you are outside fullscreen rendering, and you have disabled the `cc-plugin-diff` mod in `/plugin`.

While `cc-plugin-diff` is enabled, `/diff` opens the diff dialog instead, and these actions don't reach it, despite the context's name. To see your bindings work, disable the mod in `/plugin` and run `/diff` again outside fullscreen rendering.